### The guarded `case "session.status_idle" if ...` line

`case "session.status_idle" if event.stop_reason.type != "requires_action":` is the exit condition of the basic Python streaming loop for Claude Managed Agents custom tools. The pattern matches idle events, and the `if` guard excludes those whose stop reason is `requires_action`, which means the session is waiting on the client. Such events match no exit, so iteration continues. Any other idle stop reason reaches `break`.

```python
for event in stream:
    match event.type:
        case "agent.custom_tool_use":
            ...
        case "session.status_idle" if event.stop_reason.type != "requires_action":
            break
```

This basic loop does not recover from dropped streams or restarts.